**`credential_already_exists`: credential type decides how to replace**

`credential_already_exists` (`409`) means a Bundle has another credential with the same `allowed_hosts` and `path_prefixes` in the beta Claude Tag API, for Claude Enterprise organizations only. Read the existing credential first, since its secret may be someone else's and can't be restored. If yours should take its place, compare types. With matching types, update the existing one using your secret and settings, setting each unused optional field to `null`; a credential you were updating can then be deleted. With different types, delete the existing one, irreversibly, and resend. The resent request may still hit another error.